A ceiling such as ten advisor consultations per conversation has to be enforced client-side, because the Claude API's beta advisor tool offers no conversation-level cap. Keep a running count, and once it reaches ten with no call pending, send later requests without the advisor in `tools`. Stripping old `advisor_tool_result` blocks is unnecessary, though the `advisor-tool-2026-03-01` header is still needed. Thinking blocks in the history add a hazard: removal can trigger a 400 error unless the beta setting `thinking.block_binding.prefix_mismatch_behavior` is set to `"drop_block"`.